`0600` is the mode of the file that stores a Linked billing customer's OAuth access token in an agent's sandbox (Claude Platform OAuth, beta). The file sits in a `credentials` directory whose mode is `0700`. Updates never edit the existing file. Code running as the agent's user creates a new `0600` file with the refreshed token and renames it over the old one, so the agent never reads half a file.